**Q: In the Zoom Video SDK delegate, do the video, audio and screen share status callbacks all have the same signature? I was going to write one shared handler for them.**

They don't all match. According to the Video SDK Linux guide in the Zoom plugin for Claude, the video and audio status callbacks on `IZoomVideoSDKDelegate` follow one shape: the relevant helper plus a vector of users. The share callback is different. It receives the share helper, a single user and an `IZoomVideoSDKShareAction*`.

```cpp
virtual void onUserVideoStatusChanged(IZoomVideoSDKVideoHelper*, IVideoSDKVector<IZoomVideoSDKUser*>*) override { /* Video status changed */ }
virtual void onUserAudioStatusChanged(IZoomVideoSDKAudioHelper*, IVideoSDKVector<IZoomVideoSDKUser*>*) override { /* Audio status changed */ }
virtual void onUserShareStatusChanged(IZoomVideoSDKShareHelper*, IZoomVideoSDKUser*, IZoomVideoSDKShareAction*) override { /* Share status changed */ }
```

The helper types also differ between video and audio, so even those two callbacks share only their second parameter type.